**Organization settings > Data and privacy > Monitoring (Cowork)**

The **Monitoring** area of **Organization settings > Data and privacy** is where Team and Enterprise organizations configure the export of Cowork events through OpenTelemetry. Find the item for Cowork, which has a name such as **Cowork and Cowork in the cloud**, fill in its fields, and save. Then start a new Cowork session. Cowork loads settings when a session starts, so sessions that are already running can keep the old configuration.